### The `context_usage` field on assistant messages (TypeScript Agent SDK)

`context_usage` is a field that Claude Code fills on an assistant message when a TypeScript Agent SDK application sends `/context` as a prompt instead of calling the `getContextUsage()` method. It appears on the assistant message that delivers the command's result, and it holds an `SDKContextUsage` payload. The field requires Agent SDK v0.3.232 or later.